# Acceptance criteria: chat window behavior with Resumable Messages

These criteria cover a streaming chat interface on the Claude API with Resumable Messages (beta). A resuming request is one that continues a turn with a resumption token.

**Replayed output.** Given a delta marked `replayed: true` whose output is already on screen, the window doesn't show it a second time. The code that assembles the content block still consumes it, because a block is built from all of its deltas.

```python
def on_delta(delta, already_shown, add_to_block, show):
    add_to_block(delta)
    if delta.get("replayed") and already_shown:
        return
    show(delta)
```

**Failed resuming stream.** Given a resuming stream that fails partway, the window removes the new output of that stream. Any retry that the API serves generates new output.

**Start again.** Given an unfinished turn with no usable token, when the user picks "Start again", the window removes all of that turn's output. The request contains no token and none of the turn's blocks. If the context window is full, the app shortens the conversation before sending.

**Ask Claude to continue.** Given the same unfinished turn, when the user picks "Continue", the app prepares the turn first and then sends a `user` message after the complete blocks. Text that the user saw in the incomplete block is invisible to Claude unless the app copies it into a `text` block at the end of the `assistant` message. The test inspects the outgoing request for that copy.